A voice storytelling toy streams bedtime tales and sizes its audio buffer from the request's `max_tokens`. Once in a while the stream overflows the buffer after a second model takes over.

The toy uses server-side fallback, the beta Claude API feature (header `server-side-fallback-2026-07-01`) that retries a refused request on the models in `fallbacks`. Every attempt stands alone. It is built from the original request plus its own entry and inherits nothing from an earlier attempt. The `messages`, `system`, `tools`, `tool_choice` and other fields carry over unchanged, and each attempt uses the request's `service_tier`.

The same independence applies to length. An attempt's `max_tokens` limits that attempt's output only, so a stream that includes text from more than one attempt can total more than the limit. The buffer should allow for output from several attempts.